Code that calls several Claude models and wants answers without a reasoning step cannot hard-code a single off value. No model accepts both off values, and many models accept neither. The code therefore has to map each model to its own value, for example `"between_tools"` for Claude Sonnet 5.5 and `"disabled"` for Claude Haiku 5.5 (both limited to `high` effort or lower). That value goes in the Messages API request field `thinking.type`.